`sk-ant-admin01-` is the prefix of a Console Admin API key, whose Claude Compliance API scopes are determined by the moment of creation. Nobody selects them, and the key never gains more later. A replacement made during rotation can therefore differ from the key it replaces. If the Safety Cases API is available to the organization when you create the replacement, the new key also receives the scopes for Safety Cases.